**Blocking a connector in Claude Code: by URL or by name**

Whether a connector can be blocked by its URL depends on whether the Claude Code session is given the connector's own URL. In cloud sessions and on self-hosted runners, where it is, a URL entry blocks the connector; otherwise the denial must use the connector's name. Anthropic-provided MCP servers with a matching upstream URL are blocked by URL entries as well. Both additions came on November 4, 2026, when Claude Code 2.1.318 changed the behavior of URL entries in `deniedMcpServers`.